A product designer is trying out ideas for a like button with Claude Code. He hasn't settled on a design, so he wants to direct every step himself, but he is tired of opening the browser and clicking through each edit by hand.

The summary in the Claude Code article "Loop engineering: Getting started with loops" calls this a turn-based loop, where each prompt starts a cycle of work. It suits times when you're exploring or deciding. The piece you hand off is the check, and the tool to reach for is custom verification skills. He can write his manual steps into a SKILL.md file so Claude checks more of its own work. The article's example starts like this:

```
---
name: verify-frontend-change
description: Verify any UI change end-to-end before declaring it done.
---
```

Its steps include clicking the new control and checking the browser console.